Sync failures and refused writes are two memory store problems that a self-hosted Claude Managed Agents (beta) worker reports to different audiences. A sync failure goes into the worker's log only, and the session is never told about it. A refused write, which happens when the agent writes to a read-only store, comes back to the agent as a tool error.